**Separate billing or a different legal entity in the Claude Console**

Needing separate billing, or setting up the Claude Console for a different legal entity, calls for more than a new Workspace, because a Workspace only divides API resources by use case within the current organization. What fits these cases is a fully separate Console organization. It stands apart from the existing one, keeping its own set of members, its own billing, and its own Workspaces.